**I like the idea of Claude handling more of our pipeline, but I'm nervous about a release going out with nobody signing off. How does the AI-native SDLC playbook keep a person in control?**

It uses hooks for that. In "The AI-native SDLC playbook", the Claude Academy course for organizations that already use Claude Code, hooks hold an action until a person approves it. A release is the example given, and it is one of the actions that can be held this way, so the release waits for human approval before it proceeds. Explaining how hooks do this is among the things you should be able to do after finishing the course. SDLC stands for software development lifecycle.